In-house counsel at a diagnostics lab is reviewing the lab's use of Claude Enterprise. An administrator has handed her a spreadsheet, assembled from memory, of the Claude services the lab believes its health data agreement reaches. She wants the list that carries contractual weight.

That list is in the Implementation Guide for HIPAA Entities, which is on the Anthropic Trust Center. The guide holds the contractual list of Eligible Services, the services covered under Anthropic's Business Associate Agreement (BAA). It is also the place to check API features: not all of them are covered, and the Implementation Guide gives the full list of eligible and non-eligible features. She can compare the spreadsheet against the guide line by line, keeping in mind that the BAA covers only the single organization that accepted it.